Organization users can be listed, looked up and updated with the Anthropic Rust SDK, though no `create` method exists on that resource. Listing is a GET on `/v1/organizations/users`. Looking up one user is a GET on `/v1/organizations/users/{user_id}`, and updating that user is a POST on the same path. These calls belong to the beta resource `client.beta().organization().users()` and produce the types below when awaited.

```text
list(UserListParams)          -> Page<BetaOrganizationUser>
retrieve(UserRetrieveParams)  -> BetaOrganizationUser
update(UserUpdateParams)      -> BetaOrganizationUser
```